**Follow-up ideas in the middle of a refactor**

While Claude Code works through a long refactor, Elijah thinks of two more changes. Afraid of derailing the work, he writes them on a sticky note and waits.

Message queueing in Claude Code makes the note unnecessary. If Elijah types a message and presses `Enter` while Claude is working, Claude Code queues the message instead of interrupting the turn. The queued entries are listed in the conversation until Claude Code sends them, so he can see what is still waiting.

Shell commands with the `!` prefix, which run directly without going through Claude, can be queued the same way, as can most commands:

```bash
! npm test
```

Some commands are exceptions. Claude Code runs `/status`, for example, as soon as Elijah sends it.